**Where does Claude Desktop look for OAuth discovery when the bootstrap server does device-code auth?**

It reads RFC 8414 metadata that you serve under the `bootstrapUrl` path. When `bootstrapUrl` ends in `/bootstrap` or `/user/bootstrap`, that suffix is dropped to produce the issuer base. With `https://YOUR_BOOTSTRAP_HOST/user/bootstrap`, the request is:

```text
GET https://YOUR_BOOTSTRAP_HOST/.well-known/oauth-authorization-server
```

Your server answers with the issuer and two endpoints:

```json
{
  "issuer": "https://YOUR_BOOTSTRAP_HOST",
  "token_endpoint": "https://YOUR_BOOTSTRAP_HOST/oauth/token",
  "device_authorization_endpoint": "https://YOUR_BOOTSTRAP_HOST/oauth/device"
}
```

Keep every endpoint URL on the same origin as `bootstrapUrl`. Claude Desktop rejects metadata that points to another origin, so you can't list your upstream identity provider's token endpoint here if it lives on a different host.